**Q: Hi! Our team has settled on Claude Sonnet 5.5 as the model that hands out plans to our agents. Which agent models can actually ask it for advice?**

Eight of them can. With the advisor tool, a beta Messages API feature, the agent's model is the executor and the model handing out plans is the advisor. `claude-sonnet-5-5` is a supported advisor when the executor is:

- Claude Sonnet 5.5, Sonnet 5 or Sonnet 4.6
- Claude Opus 4.8, Opus 4.7 or Opus 4.6
- Claude Haiku 5.5 or Haiku 4.5

Watch out for Claude Sonnet 5.6, which doesn't accept Sonnet 5.5 as its advisor. The only Sonnet model a Sonnet 5.6 executor supports in that role is `claude-sonnet-5-6`. Sending the unsupported pair fails with a `400 invalid_request_error`.